The compromised MCP tunnel response in Claude Enterprise is the procedure to follow when a cluster, host, or Owner's account could be exposed on a research preview tunnel whose page says "Use connect tokens for this tunnel" or shows a **Beta token**. It starts after an Owner has revoked each active Tunnels API key through **Manage keys** on the **Tunnels** page. The check of each tunnel is included in this response.